**Pinning only the port in a JSON definition**

Yuki, a research engineer, adds servers to Claude Code from JSON. Her lab's experiment-tracking service handles app sign-up automatically, so she has no ID or secret to supply, but she wants the login to come back on port 8080 each time. She has considered filling in a placeholder ID just to complete the config.

No ID is needed. The service is an MCP (Model Context Protocol) server with OAuth, and by default Claude Code picks a random available port for the OAuth callback. With `claude mcp add-json`, setting `callbackPort` on its own in the `oauth` object fixes the port and lets Claude Code register the client automatically:

```bash
claude mcp add-json my-server \
  '{"type":"http","url":"https://mcp.example.com/mcp","oauth":{"callbackPort":8080}}'
```

The `oauth` object here has no `clientId`, and the command has no `--client-secret` flag. Those belong to the setup with pre-configured credentials.